Where Claude Code writes its files, and which Windows programs and machine-wide configuration its child processes use, can't be decided by `env` in `.claude/settings.json` or `.claude/settings.local.json`. Use the shell, user settings, or managed settings. The Windows group includes `ComSpec`, `SystemRoot`, `PATHEXT`, `PSModulePath`, `ProgramData`, `LOCALAPPDATA`, and the `ProgramFiles` family. The file-location group, mostly restricted from v2.1.251 (`HOME` and `XDG_CONFIG_HOME` were blocked earlier), includes `HOME`, `TEMP`, `TMP`, `TMPDIR`, the `XDG_*` family, `CLAUDE_CODE_TMPDIR`, and `CLAUDE_CONFIG_DIR`.